**Frequently asked questions: what you host when you use Anthropic's tools on the Claude API**

*If Anthropic designed a tool, does Anthropic also run it?*
Not always. For bash, text editor and memory, Anthropic fixes the tool's name, its schema and the pattern in which Claude uses it, but the execution happens in your harness, meaning the application code that receives Claude's tool calls and acts on them. These are the client-side tools.

*Which tools need no execution code from me?*
Code execution, web search and web fetch. They are server-side tools and run entirely on Anthropic infrastructure. Your part is to declare them in `tools`, and Claude handles the rest.

*I want Claude to run code, but I don't want to maintain a sandbox. What fits?*
The code execution tool exists for that case. Anthropic hosts the container, which comes with built-in file and bash sub-tools. Nothing is executed on the client.

*Is every tool strictly one side or the other?*
Computer use is the exception. It lets Claude work with GUIs, web apps and other visual interfaces by taking screenshots and issuing mouse and keyboard commands. You can self-host it, in which case it is client-side and you run the environment, or you can use it server-side in an environment that Anthropic hosts.

*Can I design my own schema for bash or text editor?*
The definition of these tools belongs to Anthropic. What you write is the behavior behind the definition: the code that carries out each call when Claude makes it.